**`github` plugin source**

The `github` plugin source in a Claude Code `marketplace.json` fetches a plugin from a GitHub repository. Its `repo` field takes `owner/repo`. Two fields are optional: `ref`, a branch or tag that defaults to the repository's default branch, and `sha`, a full 40-character lowercase commit SHA. When both are set, Claude Code checks out `sha`.

```json
{
  "name": "formatter",
  "source": {
    "source": "github",
    "repo": "your-org/formatter",
    "ref": "v2.0.0",
    "sha": "a1b2c3d4e5f6a7b8c9d0e1f2a3b4c5d6e7f8a9b0"
  }
}
```